Cut-off output, larger `usage` numbers, and outdated cost estimates can all follow a move from Claude Haiku 4.5 to Claude Haiku 5.5 on the Messages API. The newer model's tokenizer fits less text into each given number of tokens, so token counting reports more for identical text and an inherited `max_tokens` value might end a response early. Budgets must be rebuilt with the new model's own counts and prices, long-prompt pricing included, since Claude Haiku 5.5 charges more for long prompts. Fresh counts come from setting `model` to `claude-haiku-5-5`.